**Q: I'm new to tunnels and I see both mcp-proxy and cloudflared in the Anthropic MCP tunnel stack. They sound like the same thing to me. What does each one do?**

They have separate jobs in the stack that the mcp-tunnels plugin's `/create-docker-mcp-tunnel` command builds so that Claude can call a private MCP server.

mcp-proxy is Anthropic's proxy. It terminates the inner TLS handshake using a certificate that you control, validates the IP addresses of upstreams (the MCP servers behind it), and routes requests by hostname.

cloudflared is the tunnel agent. It makes an outbound-only connection to the Anthropic tunnel edge, and it shares the proxy's network namespace.